**Data handling for Managed Agents memory stores: questions and answers**

Memory stores are the Claude Managed Agents feature, in beta on every supported model, that preserves information for an agent between sessions. These answers cover the feature's retention and HIPAA status.

*Are memory stores eligible for zero data retention (ZDR)?*
No, with one exception. Self-hosted Managed Agents under Legacy ZDR fall outside the general rule. In every other case the status is "not eligible."

*How long does a session transcript last?*
It lasts until you delete it. A Managed Agents session is a stateful resource. Although the next session starts with a fresh context by default, the earlier transcript is not removed just because the session ended.

*Are memory stores eligible for HIPAA?*
They are not. The ineligibility is wider than memory: it covers all Managed Agents sub-features, so leaving memory stores out of a design does not make the rest of Managed Agents eligible.

*Which endpoints does this status apply to?*
Three endpoints are named as applicable:

* `/v1/agents`
* `/v1/sessions`
* `/v1/environments`

*Does the Legacy ZDR exception also change the HIPAA status?*
The exception for self-hosted Managed Agents is stated for ZDR only. The HIPAA status is "not eligible" across Managed Agents sub-features and carries no matching exception.